In the PHP SDK for Claude Managed Agents, `$client->beta->agents->create()` and `$client->beta->sessions->create()` form the minimal setup, called in that order. The first call produces an agent, a reusable and versioned object that holds the model, system prompt and tools. The second starts a session that points at that agent and at an environment created earlier.

```php
$agent = $client->beta->agents->create(
    name: 'Coding Assistant',
    model: 'claude-opus-5-6',
    system: 'You are a helpful coding assistant.',
);
$session = $client->beta->sessions->create(
    agent: $agent->id,
    environmentID: $environment->id,
);
```